**Claude Managed Agents sessions and API spans**

A Claude Managed Agents session runs the agent loop on Anthropic's infrastructure, inside an environment, the container where the agent's tools execute. Because the loop runs there, the OpenTelemetry spans (timed steps in a trace) for turns, model requests and toolset tools are API spans. The Claude API emits them on Anthropic's side, and the SDK in your process does not produce them. API spans are available on the Claude API only and reach your backend through a destination registered in the Console. This tracing is in beta, so span names and attributes can change between versions.